**Q: I tried `modelPricing` in `~/.claude/settings.json`, then through `--settings`. Costs still show list price. Where does it go?**

Neither location works, because `modelPricing`, the Claude Code setting that reports spend at contracted rates (v2.1.242 or later), is a managed-only key. Deploy it through server-managed settings, an MDM policy, a `managed-settings.json` file or a policy helper.

Claude Code ignores the key in user, project and local settings, in `--settings`, and on Windows in the user-writable HKCU registry.

One timing detail applies to server-managed settings: each session reports costs at list price until that session's settings fetch has confirmed the setting. List-price figures before that confirmation are therefore expected.